No single effort setting can be assumed right for research workloads on Claude, so test the model that you plan to ship. (Effort controls how much a model thinks, calls tools, and checks its work.) In one Anthropic measurement, raising effort from `low` to `medium` brought no measurable gain, and `high` added 3.3 points for 3.2 times the cost, $4.82 USD per task against $1.49 USD; that was Claude Fable 5.2 on DeepResearch Bench II. In another, `low` trailed `medium` by 13.3 points; that was Claude Opus 5.5 on DRACO.